**Directory changes inside a backgrounded Claude Code command**

Take a command that switches into a subfolder, starts a dev server, and continues running in the background. Later commands in that Claude Code session do not start in the subfolder, because the session's working directory is left unchanged. This applies to any command with `cd`, `pushd`, `popd`, or `chdir` in it that stays running in the background. The result spells it out: `Session cwd remains <dir>; directory changes made by the backgrounded command do not apply to subsequent commands.`